A recruiter has thirty completed screening interviews for a support role and an afternoon to produce a shortlist. He hopes the AI interviewer will put the candidates in order and drop the weakest ten.

Tracy AI Interviewer, Qode's plugin in the Claude marketplace, will not do that. According to its listing, it does not score, rank or reject people, and it never makes a decision about a participant. The listing says, "A person decides." What the recruiter gets for each candidate is whether they completed the interview and a summary of their answers against the fields he chose. The shortlist is his to build, and the listing adds an instruction for hosts: "Review every result yourself before acting on it."